**`tool_use` and `tool_result` blocks in the Claude Messages API (beta)**

A `tool_use` block is what a `POST /v1/messages` response may contain when the requested model uses a client tool, meaning a tool that the caller runs:

```json
{
  "type": "tool_use",
  "id": "toolu_01D7FLrfh4GYq7yT1ULFeyMV",
  "name": "get_stock_price",
  "input": {"ticker": "^GSPC"}
}
```

The caller executes `get_stock_price` with that `input`. A `tool_result` block optionally reports the outcome in a subsequent `user` message, and its `tool_use_id` repeats the `id` above:

```json
{
  "type": "tool_result",
  "tool_use_id": "toolu_01D7FLrfh4GYq7yT1ULFeyMV",
  "content": "259.75 USD"
}
```